`src/server.ts` and `src/server-http.ts` are the two entrypoints of the Managed Agents MCP server (TypeScript) quickstart in anthropics/claude-quickstarts. The first speaks stdio and serves Claude Desktop and Claude Code. The second speaks Streamable HTTP and serves a claude.ai custom connector. Both expose one shared tool set, so the transport changes between them while the tools stay the same.